**We go live with Claude-based comment moderation on Monday. What belongs on the production checklist?**

Anthropic names three best practices for content moderation with Claude in production.

1. **Provide clear feedback to users.** Anyone whose input is blocked, or whose response is flagged, should get an informative, constructive account of the reason and of how to rephrase.
2. **Analyze moderated content.** Keep track of which types of content get flagged, so that you can identify trends and potential areas for improvement.
3. **Continuously evaluate and improve.** Assess performance regularly with metrics such as precision and recall, then refine your prompts, keywords and assessment criteria using that data.

Deploy once you are confident in the quality of your solution.